Rafael maintains the build automation for a logistics startup on GitHub. Claude already comments on his team's pull requests, but he wants Claude involved in other repository tasks that his team defines itself.

What he has now is Code Review for Claude Code, available on Team and Enterprise plans and not with zero data retention enabled. It analyzes pull requests and posts findings as inline comments. Guidance files such as CLAUDE.md and REVIEW.md in the repository change what it flags, but the output is still a review.

For custom automation beyond Code Review, the fitting option is GitHub Actions: Claude can be run in a team's own GitHub Actions workflows. Rafael should turn to the GitHub Actions integration for the tasks that go past reviewing.